**Q: So I searched the MCP directory for our connector and the entry has no URL at all. Can I still reference it in my plugin somehow?**

Yes, by name. The cowork-plugin-customizer skill in Anthropic's anthropics/knowledge-work-plugins repository explains that some MCP directory entries have no `url` because the endpoint is dynamic: the admin provides it when connecting the server. Such a server can still be referenced in the plugin's MCP config. The condition is that the MCP server name in the config matches the directory entry name. According to the skill, a name match of that kind is treated the same as a URL match.